Fractional inches keep tripping up a woodworking app's cut-list agent: boards come out an eighth too short. The developer has added three paragraphs about fractions to the prompt and is drafting a fourth, reviewing failures with the same model that runs the app.

The `/claude-api hillclimb` workflow leaves two freedoms on the diagnosing side, unless the user objects. First, the model that reads transcripts and proposes changes does not have to be the model under test, and using a stronger Claude model for diagnosis is often worth it. Second, a proposed change does not have to be prose. When a concrete helper script, a code snippet or a worked example would guide the model better than another paragraph of instructions, that is what gets written.

For the cut-list agent, a round could try a small script that adds fractional lengths, or one fully worked cut list.